**Why do some transparency log tile responses say `no-store` while others have a long `max-age`?**

The header depends on whether the tile is full or partial. In the Access Transparency transparency log (beta, Compliance API), tiles are static chunks of hashes or entries served in the tlog-tiles format.

| Tile | `Cache-Control` |
| --- | --- |
| Full | `private, max-age=604800, immutable` |
| Partial (`.p/{width}` suffix) | `private, no-store` |

A full tile is immutable, so its bytes never change. A partial tile is superseded as the tree grows, which is why it is marked `no-store`. Both kinds are `private`. Entry bundles at `/v1/compliance/transparency_log/tile/entries/{index}` follow the same caching as hash tiles at `/v1/compliance/transparency_log/tile/{level}/{index}`.